A technical writer is preparing an onboarding guide for data scientists who will use Claude with Modal. She needs the exact names of the actions that Claude can call, so that new hires recognize them when they appear.

Those callable actions are the connector's tools, and the Modal connector in the Claude marketplace provides six:

```
modal_docs_fetch
modal_docs_list
modal_docs_search
modal_environment_info
modal_exec_bash
modal_exec_python
```

She can group them by prefix in her guide. Three begin with `modal_docs_`: `modal_docs_fetch`, `modal_docs_list` and `modal_docs_search`. Two begin with `modal_exec_`: `modal_exec_bash` and `modal_exec_python`. The remaining one is `modal_environment_info`. Every name starts with `modal_` and is written in lowercase with underscores, so she copies them exactly as the Modal listing shows them.